A new platform engineer, Aiko, has inherited a contract-drafting service that calls the Claude API. Her predecessor left a wiki note with some numbers about how much traffic the account can handle, but the note is undated, and nobody on the team can say whether it still holds. She has been about to run a load test just to see where requests start failing.

The Claude Console answers her question directly. A Claude API customer can view their usage tier there, along with their current rate limits. Those figures matter for a second reason. Higher limits can be requested in the Claude Console only when usage has reached at least 50% of the current limits, so Aiko can compare her traffic against the displayed numbers to see whether the service qualifies.